Turning off idle cleanup is part of preparing a self-hosted Claude Managed Agents database restore, yet on Docker Compose a leftover shell variable can undo that work. When the terminal holds a value for it, idle cleanup can become active again. Clear the variable before you stop the stack with `docker compose down`, in the terminal used for the whole restore:

```bash
unset CMA_SANDBOX_WORKSPACE_KEEP
```